# Choosing between regex and BM25 tool search in the Claude API

The Claude API's tool search tool lets Claude look through a large tool catalog and load only the definitions it needs. It comes in two variants, both available on Claude 4.5 and later models. You pick one by placing its JSON entry in the request's `tools` array.

The regex variant:

```json
{
  "type": "tool_search_tool_regex_20251119",
  "name": "tool_search_tool_regex"
}
```

The BM25 variant:

```json
{
  "type": "tool_search_tool_bm25_20251119",
  "name": "tool_search_tool_bm25"
}
```

They differ in the kind of search that Claude writes.

| | Regex | BM25 |
|---|---|---|
| Search format | Python `re.search()` pattern | Natural language query |
| Length limit | 200 characters | 500 characters |

**Choose regex when you want pattern matching.** On a supported model such as `claude-opus-5-6`, Claude writes regular expressions for this variant and does not phrase its search as a sentence. Letter case is ignored during matching. Three common patterns show what this format can express:

- `"weather"` finds tools whose name or description contains that word.
- `"get_.*_data"` picks up a family of similarly named tools, such as `get_user_data` and `get_weather_data`.
- `"database.*query|query.*database"` accepts the two words in either order.

**Choose BM25 when you want searches in ordinary language.** With `tool_search_tool_bm25_20251119`, the same model states what it is looking for in natural language, and each query can run to 500 characters.

In both cases Claude composes the search itself. Your part is to declare the variant with its exact `type` and `name` pair. The `type` carries the `20251119` suffix, and the `name` in each entry above does not.